For Claude Tag sessions to call a service's hosts and paths with a credential attached, an organization stores that credential in a Bundle the sessions use. Every HTTP method is then open to those hosts and paths, and Claude Tag puts the credential on the requests. Claude's fetch tool, as well as API requests and Git operations on GitHub, are excluded when the environment is Anthropic-hosted. The beta organization API endpoint is Create Bundle Credential, `POST /v1/organizations/claude_tag/bundles/{bundle_id}/credentials`.